**What bar does an adverse event have to clear to be "Definitely Related" on the five-level example scale in the clinical-trial-protocol skill's template?**

The NIH/FDA template in Anthropic's clinical-trial-protocol skill asks for clear evidence suggesting a causal relationship, with other contributing factors ruled out. The event, which can be an abnormal laboratory test result, must occur in a plausible time relationship to administration of the study intervention, and concurrent disease or other drugs or chemicals cannot explain it. The response to withdrawing the intervention, called dechallenge, should be clinically plausible. Finally, the event must be pharmacologically or phenomenologically definitive, using a satisfactory rechallenge procedure if necessary.